**Q: Does switching effort levels between attempts make Claude solve more? 97% versus 95.3% looks like escalation itself adds quality.**

Most of that small gain comes from having a second attempt. The figures are for Claude Opus 5.5 on a SWE-bench Pro subset: `low` effort with failures re-run at `high` solved about 97% of tasks, and a single pass at `high` solved 95.3%. When Anthropic instead took the failures of one `high` run and re-ran them at `high`, the score was about the same as with escalation, for more money. Adopt the low-then-high policy for its price, about $0.17 USD per task against $0.29 USD. It requires a failure signal such as tests, and it adds latency on failed tasks.